Giving a Claude Tag Bundle write access to everything the GitHub App can reach in one GitHub organization takes a single entry. If the App comes to reach another repository there afterward, that repository is included without a new entry. In the beta Claude Tag API for Claude Enterprise organizations, the form is `owner/*`, for example `acme/*`, and only the write access list accepts it.